An operations manager at an advisory practice is deciding whether the team should try an AI assistant. He has two plain questions. Will it keep a copy of the clients' records, and can it change an entry in the firm's client database on its own?

The marketplace listing for Claude for Financial Advisors, a plugin for Claude Cowork, answers both. The plugin holds no client data. It draws live data from the tools the firm already uses, through third-party connectors to those tools. On the second question, the advisor approves any write back to an external system. A write back is a change sent from Claude into outside software. When a workflow has something to record in one of the firm's tools, an advisor's approval is required for that change.